**If I DM Claude Tag and have it open a pull request, will GitHub list me as the author?**

GitHub will list the Claude GitHub App. Most work in a one-to-one DM, for a user who has connected a Claude account, runs under that user's credentials and carries their name, but pull requests are the exception. Claude authors them as the Claude GitHub App from DMs just as it does from Slack channels, so the repository's history shows one author whichever route the request took. The author name doesn't widen access, though. A DM session can work only with the repositories connected on your own account.